A wrongly shaped cookbook tag on a Managed Agent fails silently: it is not counted for attribution, and the notebook author sees no error. To be counted, the tag takes the prefix `claude-cookbooks/` and then the notebook's filename converted to kebab-case, written with only lowercase letters, digits and hyphens. A notebook named `data_analyst_agent.ipynb` therefore yields `claude-cookbooks/data-analyst-agent`. This format governs the `anthropic_cookbook` metadata value described in the Claude Cookbooks contributing guide.